**The limits of silence: interpreting preserved-thinking responses**

A `thinking` block from a Claude model with preserved thinking (Claude Fable 5.2 and 5.1, Claude Mythos 5.2 and 5.1, Opus 5.5+, Sonnet 5.5+, Claude Haiku 5.5) carries a `signature` recording the system prompt, tools and messages that preceded it, along with the model that wrote it. A request field controls what happens when the replayed conversation no longer matches that record: `drop_block` discards the reasoning, and `error` fails the request.

Leaving that field unset makes success ambiguous. Such a request can come back with nothing dropped and no 400 even though its history was edited. This does not hold where enforcement is the default, namely on the 5.6 models, Claude Fable 5.2, Claude Mythos 5.2 and, on the Claude API, Vertex and Foundry, Claude Mythos 5.1. There, a request carrying only the preserved-thinking header is still rejected with a 400.

Outside that group, the header sent without the field turns silence into data. Responses include `thinking_mismatch_allowed` entries, which reveal edits while the model's input stays the same. They undercount: `drop_block` may remove more than they show.

With `drop_block` set, the reader has to separate the output of two checks that report into one response. The prefix check emits `prefix_binding_mismatch` when earlier content changed. The model check emits `model_binding_mismatch` when a conversation has moved to a model unable to read an older block. Entries of the second kind are expected and unbilled, point to no bug in the application, and have produced no 400 in any test to date. They still represent lost reasoning, so a report lists them, but in their own column, because only `prefix_binding_mismatch` measures history edits.